In Claude Platform on AWS, AWS supplies three things. The first is the authentication layer, which accepts either SigV4 (AWS request signing) or an API key. The second is access control based on AWS IAM. The third is billing integration through AWS Marketplace. The offering is a commercial integration for billing and access through AWS, and the Claude models themselves run on Anthropic-managed infrastructure.